**Q: I run a small online shop and customers message me everywhere, some on Instagram, some on WhatsApp, some by email. A friend said the Chatway plugin for Claude only handles the chat box on a website. Is that true?**

Your friend is mistaken. According to its Claude marketplace listing, the "Omnichannel Customer Support - Chatway" plugin lets you reply to customers across five channels: website live chat, WhatsApp Business, Facebook Messenger, Instagram DMs and email. The listing says these replies happen in one shared inbox. Website live chat is just one of the five. For WhatsApp, note that the listing names WhatsApp Business specifically, and for Instagram it names direct messages (DMs).